**Which requests are actually affected by the extended thinking deprecation? We use several Claude models and I need to scope the work.**

Search your Claude API calls for `thinking.type` set to `"enabled"`, the extended thinking setting that comes with a fixed `budget_tokens` value. Two groups of those calls should move to adaptive thinking. The first is anything sent to Claude Opus 4.6 or Claude Sonnet 4.6, where the requests still succeed but extended thinking is deprecated. The second is anything you plan to point at a Claude 4.7 or later model, such as Claude Opus 5.6, since those models reject `"enabled"` with a 400 error.

Calls to Claude Opus 4.5 and Claude Haiku 4.5 are out of scope for now, because extended thinking is the only kind those two models have.